A fall from ~95% to ~65% offline accuracy in the span of a month is what pushed one data team to handle skill upkeep as engineering work. According to the team, the cause was stale documentation: the data model changes every day, and skill docs describing it go wrong within weeks unless someone actively maintains them. The team is Anthropic's own, and it described this decline in its Claude-based analytics agent in an article dated June 3, 2026, under the advice "Treat skill maintenance as a first class citizen."